A school district's AV technician, Marcus, is scripting two summer chores: moving the classroom meeting-room systems to a different software version and removing a retired user device. He assumes both calls offer the same choice of permissions.

They do not. The granular OAuth scopes reference in the Zoom plugin (`partner-built/zoom-plugin` in Anthropic's `knowledge-work-plugins` repository) lists the permission strings, called scopes, for each Zoom Rooms Devices endpoint:

| Endpoint | Scope |
|---|---|
| Change Zoom Rooms app version | `zoom_rooms:update:device_app_version:admin` or `zoom_rooms:update:device_app_version:master` |
| Delete a Zoom Room user device | `zoom_rooms:delete:device:admin` |

The version change comes in two variants, `:admin` and `:master`. The device deletion is listed only with `:admin`. Marcus can pick either suffix for the app version call, but for deleting the device the reference gives him `zoom_rooms:delete:device:admin` and no `:master` counterpart.